A lab coordinator uses an agent on Claude Managed Agents to start simulations through an MCP server. Each simulation takes most of a night, and he still wants to ask the agent questions and have it continue other work in the meantime.

MCP Tasks, in beta on Claude Managed Agents as of December 9, 2026, fits this pattern. An MCP server can run a long call as an MCP Task, which is a background job that runs for up to 24 hours. While it runs, the agent keeps working and keeps replying to the user's messages.

An overnight simulation falls within the 24-hour limit. To use the feature, the lab's developer sets `async_tools` to `{"type": "enabled"}` when creating the session, and the server must support the MCP Tasks extension and protocol version 2026-07-28. The result goes back to the agent when the task finishes.